# Ask the editor: is my code review Skill too thin for several Claude models?

*"My Agent Skill for code review is four lines: look at structure and organization, hunt for bugs and edge cases, propose readability and maintainability improvements, and confirm project conventions. I tried it on Claude Opus. We also plan to run it on Claude Haiku and Claude Sonnet. Should I make it stricter?"*

Brevity is appropriate for this task. Code review is a *high-freedom* job, meaning the Skill offers general direction and leaves the method to Claude. Decisions depend on context and heuristics steer the work, much like an open field where many paths end in success. Your four lines match that pattern.

The gap is in your testing. A Skill adds to whatever model runs it, so its effectiveness depends on that model. Try it with real usage on each model you intend to use, and bring a different question to each:

- On Claude Haiku, the fast and economical model, see whether the four lines supply enough guidance. Instructions that are perfect for Opus might need more detail here.
- On Claude Sonnet, the balanced model, judge whether the Skill is clear and efficient.
- On Claude Opus, built for powerful reasoning, check that the Skill avoids over-explaining.

If the Haiku run leads you to add detail, put the Opus question to the longer text as well. A Skill shared across models should aim for wording that works well on every one of them.